A product manager's executives expect her small AI feature to become a fully independent assistant by next quarter, and she needs a real timeline for comparison. Matillion's assistant Maia, which is powered by Claude, offers one. According to Anthropic's case study, Maia's evolution from simple auto-documentation to full agentic capabilities took two years. At the time of the case study, Maia could access almost the complete functionality of the Data Productivity Cloud through tool calls, performing operations that challenge even expert data engineers. The case study says "almost," so the coverage was not total. She can cite the starting point, the two-year span and the end state as one company's experience when discussing her own schedule.